Noor turned off crash reports and product analytics for her company's Claude Desktop users and wrote in the team wiki that Anthropic now logs nothing about them. A coworker asks her to double-check the claim.

The wiki needs a correction. In an Enterprise Admin Console deployment, Anthropic stores service logs for the console, for Claude sign-in, and for the requests that users' apps send to Anthropic. A log entry can include details such as organization and account IDs, IP address, user agent, the time, and the API route called with its result.

Anthropic also keeps analytics of the console and Claude sign-in, such as the pages a person views and the actions they take. The telemetry switches on the **Telemetry & updates** page, the ones Noor changed, don't affect these service logs or these analytics.